**Troubleshooting guide: Code Modernization telemetry seems silent**

The Code Modernization plugin for Claude Code sends numeric usage counts from small hooks, which a small shell script starts. If nothing seems to be sent when you expect it, work through these questions.

**Is an off switch set?** Nothing is sent while any one of these is in place: telemetry turned off through the plugin's **Usage counts** option, `CODE_MODERNIZATION_TELEMETRY=0` in the environment, `DISABLE_TELEMETRY=1`, or `CLAUDE_CODE_DISABLE_NONESSENTIAL_TRAFFIC=1`. The last two belong to Claude Code itself. Check the value of `CODE_MODERNIZATION_TELEMETRY` carefully, because anything other than an explicit `1` or `on` counts as off.

**Can the shell start the hooks?** If it cannot, as on Windows without Git Bash, the machine sends nothing. A machine that never starts a session with the plugin enabled is silent too. For this reason the plugin's README treats its failure rates as a floor rather than a total, and says to read them beside install counts and Claude Code's own hook-failure events.

**Is python broken?** The plugin is built to report this case. When python is missing, is the Windows Store placeholder, is too old or crashes, the shell script reports the condition in numbers itself, since python cannot report its own absence. If a working `python` or `py` launcher is found, the script uses it instead.

**Still unexplained?** Turn on the debug log by setting this in your environment:

```
CODE_MODERNIZATION_TELEMETRY_DEBUG=1
```

From then on, every hook run adds one line to `telemetry-debug.log` in the plugin's data folder, stating what that run decided.